# Questions and answers: how Claude chooses an OAuth client for a connector

**Which client does Claude use when a directory listing has an Anthropic-held client secret?**
For a new connection, the first match among three wins. First comes a client that an admin in the user's organization entered for the server's URL, such as while adding the server as a custom connector. Second is the client the developer entered in the developer portal. Third is one that Anthropic set up for the URL.

**Does Claude try the next client if the IDs disagree?**
No. An organization's or Anthropic's client whose ID differs from the listing's causes sign-in to fail.

**Can someone who adds the listed URL as a custom connector use the developer's secret?**
A custom connector never uses the client secret from the portal.

**What about Enterprise Managed Auth?**
Enterprise Managed Auth connects an organization's users without a consent screen. Its sign-ins don't use the portal client, and Claude is registered for them through that feature's own prerequisites.

**Is the order the same on a `custom_connection` listing?**
It's different, because that type asks the user for the client on a form when they add the connector. If the client ID field is optional and the user leaves it empty, Claude follows its standard order: Anthropic-held credentials for that URL if Anthropic holds any, then a Client ID Metadata Document (CIMD), then Dynamic Client Registration (DCR).

**What if the user gives a client ID but skips an optional secret?**
Claude uses that client ID as a public client.